A developer facing an unfamiliar module may want to know how it works and where to start reading. One sentence to Claude Code covers both: "walk me through how [module] works, then tell me where the entry point is," with the module's name in place of the brackets. Anthropic's Claude Code communications kit, written for teams rolling out the tool, lists this as its prompt for understanding code.